**Shelving a memory without deleting it**

A quarter's formatting rules are obsolete, but you'd like to keep them in the store under an `/archive/` directory. In Claude Managed Agents memory stores (beta), giving a memory a different path is a rename, and it is done by ID through the same call that edits text. The Python SDK form is `client.beta.memory_stores.memories.update(mem.id, memory_store_id=store.id, path="/archive/2026_q1_formatting.md")`, where `mem` is the memory and `store` holds it. Adding a `content` argument to that `update()` call would change the text in the same request.